**Q: What's a good way to lay out a prompt for a multi-part workbook with Claude's Excel skill?**

Name each sheet, divide it into labeled sections with their data, and finish with a formatting request. The portfolio prompt for the `xlsx` skill in the Claude Cookbook's financial Skills notebook (Python) follows this outline, shown here without its data and chart lines:

```text
Create a portfolio analysis Excel workbook with 2 sheets:
Sheet 1 - "Portfolio Overview":
Section 1 - Holdings (top of sheet):
Section 2 - Portfolio Summary:
Sheet 2 - "Sector Analysis & Risk":
Section 1 - Sector Allocation:
Section 2 - Key Risk Metrics:
Section 3 - Rebalancing Recommendations:
Apply professional formatting with clear sections and headers.
```

Under each section label sits the content for it, such as the holdings table, the sector percentages or lines like "Maximum Drawdown: -12.3%".